**Q: I tend to give one-word answers. Will the ip-legal interview keep grilling me until I elaborate?**

It isn't supposed to. The cold-start-interview skill, the setup interview for the ip-legal plugin in Anthropic's claude-for-legal repository, allows Claude to follow up once on a short answer but tells it not to drill.

Suppose you describe your enforcement style as "aggressive." The skill's sample follow-up is: "aggressive — does that mean C&D on first sighting, or after a brief outreach?" C&D means a cease-and-desist letter. After that single follow-up, Claude is told to move on, because the question can always be asked later when it comes up in a real review.